**`managedMcpServers` and user-defined servers in Code sessions**

`managedMcpServers` is the Claude Desktop on 3P configuration key that lists an organization's managed MCP servers. When at least one of its entries isn't `policy-only`, a Code session doesn't load the MCP servers that users define on Claude Code's side, whether in `~/.claude.json`, in a project's `.mcp.json`, or with `claude mcp add`. Two groups still load: the managed servers, which the app connects and supplies to the session itself, and MCP servers bundled in plugins.